**`server_tool_use` and `active_seconds` inside `usage`**

Alongside token counts, the cumulative `usage` object of a Claude Managed Agents session holds `server_tool_use` and `active_seconds`. `server_tool_use` counts web search and web fetch requests. `usage.active_seconds` measures the time during which at least one thread was running, and a period when threads overlap is counted only once. A similarly named field, `stats.active_seconds`, sits in the timing statistics and is calculated differently, by summing the time of each thread.